How can the builder of a museum audio-guide chatbot confirm that the long exhibit catalog in its prompt is really being reused between visitor questions? Replies feel quick, but a feeling is not evidence.

Cache diagnostics on the Claude Messages API gives a clear check. Include the `diagnostics` object on every turn, and from the second turn onward set `previous_message_id` to the `id` of the preceding response. On such a turn, look at two values. If `diagnostics` in the response is `null` and `usage.cache_read_input_tokens` is high, the prompt cache hit: nothing diverged before the last cache breakpoint, and the stored prefix was read. This reading holds only when a real `id` was passed. On the first turn, where `previous_message_id` is `null`, `diagnostics` is always `null` and proves nothing about a hit.